On Monday, a mobile developer named Aisha signs her coding assistant in to her employer's organization, as IT requested. She then tries to dictate a request by voice and looks for the outside services she had linked through her own account. Neither is there, and she suspects a broken install.

This is expected behavior. While developers are signed in to their Enterprise Admin Console organization from Claude Code, four things aren't available: Remote Control, cloud sessions, voice mode, and connectors from their claude.ai account. Anthropic stated this limit in its changelog on November 20, 2026, when it added Claude Code to the Enterprise Admin Console in beta. Aisha's missing voice mode and claude.ai connectors are two of the four, and she should also expect Remote Control and cloud sessions to be unavailable for as long as she is signed in.